`read:analytics` and `read:spend_limits` belong to different APIs, the analytics APIs and the Spend Limits API, yet both can sit on the same Enterprise Admin API key. The pair illustrates a general rule in Claude Enterprise: scopes are the permissions selected for a key, and a single key may carry scopes drawn from several APIs together.